Prompt caching leaves Claude's answers unchanged. The feature lets the API resume from a stored prefix of the prompt, which reduces processing time and cost for repeated content, and it has no effect on how output tokens are generated. A Messages API request that opts in with `cache_control` receives a response identical to the one it would get without caching.